An IT administrator at a logistics firm has generated an Amazon Bedrock API key and wants every managed laptop to reach Claude without anyone installing AWS tools. She needs to know where the key goes.

She is deploying Claude Desktop on 3P, meaning the desktop app configured for a third-party inference provider, and her provider is Amazon Bedrock Mantle. The key belongs in `inferenceBedrockBearerToken`, a string setting available since version 1.2581.0 and labeled **AWS bearer token** in the in-app configuration window. It holds a static bearer token for inference, and for Mantle that token is the Bedrock API key.

Where a provider supports profile or helper-script credentials, those are preferred over a static token. Mantle has no named-profile support, but it does accept a credential helper: `inferenceCredentialHelper` is an executable that prints the bearer token to stdout at runtime.